When `pip install -U "anthropic[aws]"` stops with `externally-managed-environment`, that is the PEP 668 error, which can appear with Homebrew Python on macOS and other externally managed Python setups. Run `python3 -m venv .venv && source .venv/bin/activate`, then repeat the install inside the virtual environment. The package provides a beta client for Claude Platform on AWS that signs requests with SigV4 (AWS Signature Version 4), derives the base URL from the region and manages the `anthropic-workspace-id` header. In Python code that client is `AnthropicAWS`.